**How was Airtree planning to find new uses for Claude Cowork?**

The venture capital firm planned an internal hackathon in which the team pitches Claude Cowork workflows to build. Partner Jackie Vullinghs described the plan when Anthropic asked where Cowork's most untapped potential lay at Airtree, and said the firm was "just scratching the surface." At the time of that interview some ideas had already come in, covering a portfolio snapshot portal, a travel briefing tool and automated fund analysis reporting. Vullinghs presented these as ideas so far rather than as finished workflows.